Searching a repository by meaning, whether for a human developer or for an agent that writes code, calls for embeddings tuned to code. Anthropic offers no embedding model of its own, and among Voyage AI's models the recommendation for code retrieval and agentic coding is `voyage-code-4`. Its default output is a 1024-dimensional floating-point vector. If that is larger than needed, it can be shortened: support for multiple output dimensions means the model generates Matryoshka embeddings, which arrange information from coarse to fine within a single vector.